Kenji leads a Model Context Protocol (MCP) Working Group (WG) that has been polishing a proposal in a private shared document. Most members like it, two have lingering objections, and he is unsure how to get it in front of the Core Maintainers.

WG sponsorship under SEP-3398, the MCP release cycle proposal accepted 2026-10-14, is his path. The proposal must be developed in a publicly readable repository or fork designated by the WG, so the private document has to move. The group then approves it through the existing WG decision-making process.

As lead, Kenji records the decision along with unresolved concerns, including those two objections. He then submits the ready SEP to the SEP review queue at https://voting.modelcontextprotocol.io/p/seps. A canonical SEP PR in the main MCP repository must exist before he submits for formal review.